The developer of a recipe-scanning app lists what is stored with Anthropic and finds cookbook photos from months ago. He had assumed that each photo disappeared once Claude finished reading it, so he never wrote any cleanup code.

Storage in the Claude Files API outlasts the request. An uploaded file is retained until it is explicitly deleted or reaches its configured expiration, and the feature is not eligible for zero data retention (ZDR).

The file object returned at upload includes an `expires_at` field, which can be `null`. To clear the backlog, the developer can use the Files API's list operation to find old photos and its delete operation to remove them. From then on, the app can delete each photo once the recipe has been extracted and the `file_id`, the photo's unique identifier, is no longer needed.